**How do I download the conversation from a local Cowork or Claude Code session?**

*I'm new to the Claude Compliance API. I have a session ID from the list, but I want the actual messages. What do I call?*

Append `/messages` to the local session's path and authenticate with a Compliance Access Key:

```bash
curl --fail-with-body -sS \
  "https://api.anthropic.com/v1/compliance/apps/sessions/local/{session_id}/messages" \
  -H "x-api-key: $ANTHROPIC_COMPLIANCE_ACCESS_KEY" \
  -H "anthropic-version: 2026-10-21"
```

Replace `{session_id}` with your ID, for example `clls_01HxKpLmNoPqRsTuVwXyZaBc`. The response holds the transcript of a session that ran on a user's machine.

This endpoint is available only to Claude Enterprise organizations, and coverage of some products is in beta. The key needs the `read:compliance_user_data` scope. An Admin API key (`sk-ant-admin01-...`) doesn't work and gets 403 Forbidden.